"A risk was accepted" is the sample Security posture detection rule that alerts when someone accepts the risk of not meeting a security control, so a second person can review the decision. It runs in a security information and event management (SIEM) system over stored Compliance API Activity Feed activities:

```sql
type == "org_security_control_attestation_updated"
AND status == "accepted_risk"
AND actor.type != "system_actor"
```

The last line matters because an automatic change, such as an attestation that ended (`lapsed`), keeps the `status` without being an acceptance.